**What is a beta header for on the Claude API?**

*First week with this API, so forgive the basic question. A teammate told me to add `message-threads-2026-08-12` to my requests. What does a string like that actually do?*

That string is a beta header. On the Claude API, beta headers let you use experimental features and new model capabilities before they become part of the standard API. The one your teammate gave you is for message threads, a beta feature in which the server keeps a conversation for a short time and your later requests send only the new messages. Message threads require that header. You use it together with the `thread` parameter on a `/v1/messages` request, which says whether to create a thread or continue one.